# When queued input reaches Claude in Claude Code

In an interactive Claude Code session, pressing `Enter` while Claude is working does not interrupt the turn. Claude Code queues the entry and lists it in the conversation until it is sent. The moment of delivery depends on the kind of entry.

**Messages.** An ordinary message queued while Claude is running tool calls is handed to Claude as soon as those tool calls finish, so it arrives inside the same turn. If the turn ends while messages are still waiting, Claude Code sends them without another key press, in the order they were typed.

**Commands and shell commands.** Most commands can be queued, and so can shell commands, which are inputs prefixed with `!` that run directly instead of going through Claude. Both kinds wait for the end of the turn. Claude Code then runs them one at a time in queue order. For example, these two entries, queued mid-turn, run after the turn ends, with `git status` first:

```bash
! git status
! npm test
```

**Commands that skip the queue.** Some commands run as soon as they are sent. `/status` is one. Three others each change a setting: `/model` changes the model, `/effort` changes the effort level, and `/fast` changes fast mode. Running immediately is not the same as affecting the work in progress. These three commands differ in whether the new setting applies to the turn Claude is already working on or only from the next turn.

The practical consequence is that a correction typed during tool calls can steer the current turn, while a queued `! npm test` only runs once that turn is over.